Runway Agent, the Claude-powered agent in Runway Creative, selects models on the user's behalf. According to Runway's Claude Marketplace listing, it picks the best image, video and audio model for each job. Its choices are not limited to Runway's own models, because the listing says it also draws on models from other leading labs.